# Exercise: find the faults in a user profile draft (Claude API, Python SDK)

A user profile identifies one end customer's traffic to Anthropic and is created with `POST /v1/user_profiles`. A US developer drafts one for a German company that uses her product:

1. `name` holds her internal nickname for the account, although she knows the legal name.
2. `country` is `"US"`.
3. `account_status` holds filler text until she learns the real value.
4. `reference_id` sits beside `name`.
5. `email_hash` comes from a different function than her other user profiles use.
6. She plans to repeat the create call whenever she needs the ID.

## Answers

1. `name` takes the real-world name, which for a company is its legal name when known.
2. `country` is the end customer's country.
3. Unknown values are omitted. A value in `external_user_details` can be replaced but never cleared.
4. `reference_id` belongs in `external_user_details`, along with `entity_type`, `country`, `onboarded_at`, `account_status`, `name_hash` and `email_hash`. The fields `access_type`, `name` and `metadata` are sent outside it.
5. She may choose any function, but Anthropic can see shared names or email addresses only among values computed identically, including case and whitespace handling.
6. Every call creates a new user profile, even with a matching `reference_id`. She should store the `uprof_` ID and reuse it.

```python
import hashlib
import anthropic

client = anthropic.Anthropic()

def digest(value):  # one function for every user profile
    return hashlib.sha256(value.strip().lower().encode()).hexdigest()

profile = client.user_profiles.create(
    name="Beispiel Logistik GmbH",
    external_user_details={
        "reference_id": "acct-5519",
        "country": "DE",
        "email_hash": digest("ops@example.com"),
    },
)
print(profile.id)  # store this
```

One more rule covers every field: leave out protected health information (PHI), because the user profiles API isn't a HIPAA-eligible service.